Turning off Anthropic Human Review, the review of safety findings by a small Anthropic team, has a side effect in the workspace where you do it. So does enabling Enterprise Frontier Safeguards (EFS) or adding a customer-managed key. On Claude Platform or Claude Models on Google Cloud (Anthropic managed), with EFS or Enterprise Data Controls (a beta on Claude Platform), each of these automatically switches on the records of Anthropic personnel viewing your data, for that workspace alone. The feature is Access Transparency, and you have no way to disable it.